**Q: New to AWS here. Claude Code on Amazon Bedrock is giving me trouble that seems tied to my region. Where do I start?**

Begin by finding out which models your region offers. The AWS CLI lists them:

```bash
aws bedrock list-inference-profiles --region your-region
```

Put your actual region name in place of `your-region`. If that region doesn't have what you need, point Claude Code at a supported one by setting `AWS_REGION`, for example:

```bash
export AWS_REGION=us-east-1
```

A third option is to use inference profiles, which give you cross-region access to models. They also resolve a related error: when you see "on-demand throughput isn't supported", give Claude Code an inference profile ID as the model.